A systems administrator new to Claude Code in May 2025 had three small frustrations. She couldn't find where her account details were shown, long test results weren't fully visible on screen, and reaching for the arrow keys in menus broke her Vim habits.

Each had been addressed in a recent release. Version 0.2.105 (May 8, 2025) moved system and account status to a slash command:

```text
/status
```

Version 0.2.54 (April 2, 2025) had added ctrl+r to see the full output of long tool results, which revealed the rest of her test run. Version 0.2.61 (April 2, 2025) had added menu navigation with vim-style keys (j/k) or bash/emacs shortcuts (Ctrl+n/p), so she could move through menus with j and k.